**Q: When should I pick a Meeting SDK bot for Zoom, and when should I use something else?**

A: The Meeting SDK Bot (Linux) guide in the partner-built Zoom plugin for Claude (repository anthropics/knowledge-work-plugins) lists four situations that suit a Meeting SDK bot, which joins as a real participant:

- You need to be visible in the participant list.
- You want to interact with meeting features such as chat and reactions.
- You need local recording control.
- You are processing your own meetings or have user consent.

For invisible, read-only access, the guide points to an RTMS bot instead and refers readers to `rtms/examples/rtms-bot.md`. A bot that has to post in the meeting chat, for example, fits the Meeting SDK approach.